The plugin-dev hook-development skill gives four ways to optimize Claude Code hooks, the automations that run in response to Claude Code events. First, use command hooks, which execute bash commands, for quick deterministic checks. Second, use prompt hooks, which rely on LLM-driven decisions, for complex reasoning. Third, cache validation results in temp files. Fourth, minimize I/O in hot paths.